An application that reaches Claude through the OpenAI SDK compatibility endpoint cannot use the per-request parameter that selects an inference geography. That parameter is `inference_geo`, and it is offered for Messages API requests to Claude 4.6 and later models on Claude Platform on AWS, on the Anthropic-managed version of Claude Models on Google Cloud, and on Anthropic's own first-party Claude API.